One sweater pattern from a Claude knitting-pattern writer ended before the sleeves. The developer's adapter gives such runs a zero and stamps `"status": "ok"` on all the rest.

Both habits differ from the hillclimb state schema (v2). In `state.json`, a `RepResult` records one repeated run (rep) of a test case. A successful rep has no `status` field. The field is present only when the rep is not `'ok'`, for example `'truncated'`, and `scores` is then the empty object `{}`.

```json
"v2": [
  { "rep": 0, "scores": { "correct": 1 } },
  { "rep": 1, "status": "truncated", "scores": {} }
]
```

At the variant level, the optional `errors` object counts truncated rows along with failed attempts. The report shows them as a "WARNING N not scored" badge and never includes them in the means.